**How do I read this error string piece by piece?**

*Claude Sonnet 5.5 via the Claude API gave me this, and I suspect our workers crossed two customers' threads:*

```text
messages.1.content.0: Invalid `signature` in `thinking` block. The block is bound to a different conversation. Remove the block, or set `thinking.block_binding.prefix_mismatch_behavior` to "drop_block".
```

The opening `messages.1.content.0` is the position of the rejected thinking block in your request. "A different conversation" means that the content ahead of that block differs from what was there when Claude wrote it. Preserved thinking verifies this with a prefix check, which never compares users or sessions, so the wording is no evidence of crossed threads. The message can continue and name the thing that changed, so log it in full. Other errors can resemble this one; confirm the "bound to a different conversation" wording before you act.